**Q: We already have an MCP server for our product with well-named tools. Why would our Claude plugin need a skill too? Seems redundant.**

The two pieces do different jobs. Your MCP server gives Claude the product's tools. A skill, a `SKILL.md` file of instructions, tells Claude when and how to use them. With a connector alone, Claude has to work out your workflow from tool names.

The skill is where you put the sequence of steps, the defaults, and what good output looks like. For an expense product, that could mean reading the receipt before calling `create_report`, defaulting the category from the merchant type, and replying with the report number and approval status instead of the full API response. A plugin for your own product should pair both.